**Q: I'm trying to upload `clinical-trial-protocol-skill` in Claude, but there's no skills area or Add option anywhere. Is something broken?**

Check the code execution setting. When an individual Claude user can't see skills or the Add option, the step to take is to search Settings for "Code execution" and make sure it is turned on. If your account is on a Team or Enterprise plan, contact your team admin about it. Once skills and Add are visible, you can finish adding the Clinical Trial Protocol Draft Generation skill: open skills in Claude, select Add, choose the upload option, and pick the skill zip file.